**What should I log when a Claude API beta request comes back 400?**

*Right now our logs say only "400", which tells the on-call person nothing.*

Record two fields from the JSON body. `error.message` identifies the culprit: when the Claude API rejects a value in the `anthropic-beta` header (where experimental features are named), the message opens with "Unexpected value(s)" and then shows the rejected name in backticks. `request_id`, a string starting with `req_`, is a top-level field beside `error`, not nested inside it. In Python, with the raw response text in `raw_body`:

```python
import json

body = json.loads(raw_body)
print(body["error"]["message"])
print(body["request_id"])
```

The quoted name is either invalid or a beta that your organization can't access, and both cases return this `400`.